**`BetaToolRunner` cancellation in the Anthropic TypeScript SDK**

`BetaToolRunner`, the object that `anthropic.beta.messages.toolRunner()` returns, can be cancelled through a standard `AbortSignal`. Create an `AbortController`, put its signal in the second argument of `toolRunner()`, and call `controller.abort()` when the work should stop. The runner hands that signal to its API calls and also to each tool's `run` method, which receives it in the `BetaToolRunContext`. Here `weatherTool` is a runnable tool built with a helper such as `betaZodTool`.

```ts
const controller = new AbortController();

const runner = anthropic.beta.messages.toolRunner(
  {
    model: 'claude-sonnet-5-6',
    max_tokens: 1000,
    messages: [{ role: 'user', content: 'What is the weather in San Francisco?' }],
    tools: [weatherTool],
  },
  { signal: controller.signal },
);

controller.abort();
```